**Q: Someone told me I can evaluate an agent on Claude Managed Agents without any separate eval product. True?**

According to the launch-your-agent skill, yes. The Outcome rubric is the per-run eval: the grader scores every session against it and records a verdict, such as `satisfied` or `needs_revision`, plus an explanation in the session's `outcome_evaluations[]`. Session `usage` gives cost per case alongside quality.

To test against a golden set (real past cases with known-good results), you run N sessions, one per test case, on the same agent version. It is cheap to script: loop over the cases, create a session, kick off with the case as input, and collect verdicts and outputs. Pin the agent `version` so results are comparable.